**How do I actually see that Claude's Sealed Safety Data is reaching our Google Cloud Storage bucket?**

Send test requests with no sensitive data to the workspace that uses the bucket for Enterprise Frontier Safeguards (EFS, in beta), then list the `slab/` folder:

```bash
gcloud storage ls gs://acme-claude-retention/8a3f2c1e-5b7d-4e9a-a1c6-2f4e8d0b7c35/safeguards-data/slab/
```

The path follows the pattern `gs://<bucket_name>/<organization_id>/safeguards-data/slab/`. Replace the example values with the `bucket_name` and `organization_id` from the apply command that you ran during setup. Objects listed there show that Sealed Safety Data arrives. If the command still stops with "One or more URLs matched no objects.", contact your Anthropic account team.